**Four non-OK returns in the estate-and-tax-brief skill, compared**

The estate-and-tax-brief skill in Anthropic's Claude for Financial Advisors plugin gathers data through `claude-for-financial-advisors:source-extract` subagents, each of which queries one system. Four of the statuses they can return are handled differently, and only one of them justifies dispatching the read again.

| Return | Meaning | What Claude is told to do | Re-dispatch? |
|---|---|---|---|
| `IDENTITY MISMATCH` | The read comes back with candidate households | Put the candidates to the advisor | Yes, that one read, after the advisor confirms |
| `NOTHING FOUND` | The system was reached and searched and holds nothing for the household | Report what was searched | Never |
| `PARTIAL` | Some fields were filled | Use filled fields as returned; mark each other field "— pending [system]" with the read's reason | Never |
| `NOT CONNECTED` | The system was not reachable | Make the manual-fallback offer itself, under the Connector Placeholder Convention | Never |

Each refusal to retry has its own reasoning. A `PARTIAL` read stopped either because continuing would require a write, which no read in this skill performs, or because every call errored, and a second attempt would hit the same errors. A `NOT CONNECTED` read would come back `NOT CONNECTED` again at the same cost; if the advisor connects the system later in the conversation, that counts as a fresh request.

An empty result has fixed wording: "Nothing found in [system] for [household] — searched [what the read reports it searched]". Three substitutes are ruled out because each says something false: the placeholder sentence claims the system was unreachable, a "— pending" marker claims data is still coming, and a candidate question claims someone else was found.

The subagent never settles a household's identity, which is why a mismatch has to go to the advisor first.